**Protocols that Agent Proxy carries**

Agent Proxy, the network boundary between a Claude Tag sandbox and outside systems, carries HTTP and HTTPS only. A protocol that isn't HTTP cannot cross it, even when the destination host is allowed. SSH is one example, and a database's native wire protocol is another. Allowing a host therefore opens it only to HTTP and HTTPS requests through the proxy.